**Am I right that MAIA can tell me who owns properties as well as which ones fit my criteria?**

Yes, ownership is one of the things MAIA's Claude marketplace listing says it covers. According to that listing, the geospatial research engine can answer four kinds of question about places in the United States: which places or properties match your criteria, who owns them, what is near them, and how many there are in an area. The listing also describes a list-style result. In that case MAIA returns the matching places as rows and adds contacts or other details that it researches for each row. The answer is built as a project with a map and a table.